Models such as `claude-opus-4-8`, `claude-sonnet-4-6`, `claude-opus-4-5-20251101` and `claude-haiku-4-5-20251001` work with session threads in Claude Managed Agents, as do `claude-haiku-5-5`, `claude-sonnet-5-6`, `claude-opus-5-6`, `claude-mythos-5-2` and `claude-fable-5-2`, among others. You can use the feature through Claude Models on Google Cloud (Anthropic managed), Claude Platform on AWS, Amazon Bedrock or the Claude API, with beta status on each. Its beta header is `managed-agents-2026-04-01`.